Watching the browser's network tab, the maker of a wine-pairing recommender notices her eval chart page fetching a charting library, a web font and a bottle photo from three different hosts.

A custom page built beside `report.html` in the Claude API eval and hillclimb workflow loads nothing from the network: no CDN scripts, fonts or images. It also carries a `Content-Security-Policy` meta tag, so that nothing embedded in it can load from the network either:

```html
<meta http-equiv="Content-Security-Policy" content="default-src 'none'; script-src 'unsafe-inline'; style-src 'unsafe-inline'; img-src data:">
```

She drops the remote font and keeps her scripts and styles inline in the single file. Under this policy, images are inlined as `data:` URIs, so any photo she keeps is embedded that way. The page then opens from `file://`, and eval data stays on the machine.